**Exiting an agent loop on an unexpected response**

When a Claude API response has neither finished its turn nor asked for a tool, the Python agent loop in the Claude Cookbook's programmatic tool calling (PTC) tutorial of November 24, 2025 stops instead of looping again. PTC is the beta feature (`advanced-tool-use-2025-11-20`) in which Claude calls tools from code in the code execution environment. On exit, the loop prints the reason and hands back the text of the first `BetaTextBlock`, using the fallback string below if there is none. The trigger is a `stop_reason` other than `"end_turn"` or `"tool_use"`.

```python
text_blocks = (block.text for block in response.content if isinstance(block, BetaTextBlock))
final_response = next(text_blocks, f"Stopped with reason: {response.stop_reason}")
```